**Worked Example: An Evaluation Cycle with the MCPJam Connector for Claude**

Suppose a developer maintains an MCP (Model Context Protocol) server that is saved in an MCPJam project, and wants to check it from a conversation with Claude. The MCPJam connector from the Claude marketplace covers each stage.

*Looking at the server.* The developer asks Claude to browse the project's saved servers and inspect the tools on the one under test.

*Building the suite.* An evaluation suite is a collection of test cases. Claude sets one up with `create_eval_suite` and fills it using `create_eval_case` or its plural counterpart, `create_eval_cases`. A case that is no longer wanted can be removed with `delete_eval_case`, and a whole suite with `delete_eval_suite`.

*Running it.* Claude launches an evaluation run. This step has a cost, because evaluation runs consume the organization's MCPJam credits or the provider keys that it has configured. If the developer started the run by mistake, the connector includes `cancel_eval_run`.

*Reading the outcome.* Some cases fail, so the developer asks Claude to investigate. Claude does this through the results and traces that MCPJam holds. The connector's other tools for evaluation runs include `compare_eval_run`, `backtest_eval_run` and `backtest_eval_run_judge`.

After changing the server, the developer can have Claude launch another run, which draws on the same MCPJam credits or provider keys.